Four graduate students are writing a grant proposal with Claude's help. In their old shared file, they marked paragraphs with initials in brackets to remember who wrote what and which passages came from Claude.

Claude Docs, the feature for writing documents with Claude and collaborators, keeps track of that for them. Every change to a doc is attributed to whoever made it, whether that's a person or Claude, so the bracketed initials aren't needed.

Roles follow from who starts the doc. If Amara creates it, she is its owner. The doc starts private to her, and she shares it by opening it and clicking "Share." The people she shares it with can view, comment on, or edit it. Claude Docs is available on Free, Pro, Max, Ultra, Team, and Enterprise plans.